A research assistant is asked to gather the documents behind a post-results report on a covered airline. He has the press release, but he is unsure what else the finished report will have to reference.

The earnings-analysis skill, part of the earnings-reviewer agent plugin in Anthropic's GitHub repository anthropics/financial-services, lists what every earnings update must cite:

- The earnings release, with its date and URL
- The 10-Q filing, with its filing date and an EDGAR link
- The earnings call transcript, with its date
- The investor presentation or supplemental materials, if available
- The source of the consensus estimates (Bloomberg, FactSet, etc.), with a date
- Prior guidance, taken from the previous quarter's materials

Only the investor presentation carries the condition "if available". The last item means the assistant needs materials from two quarters, the current one and the one before it.